**New versus existing Agent Skills: how the workflow changes**

Whether an Agent Skill (instructions for Claude in `SKILL.md`) is brand new or already in use, the recommended process divides the work between two roles. Claude A is the expert instance that helps design and refine the instructions. Claude B is the agent that has the Skill loaded and tests it on real tasks. The starting point and the evidence differ.

| | New Skill | Existing Skill |
|---|---|---|
| First move | Solve a problem with Claude A through normal prompting, without a Skill | Give Claude B actual tasks from real workflows, not test scenarios |
| What to notice | The context, preferences and procedural knowledge you supply, especially anything you repeat | Where Claude B struggles, succeeds or makes unexpected choices |
| What Claude A receives | The reusable pattern to capture | The current `SKILL.md` and your observation |

For a new Skill built on a BigQuery analysis, the pattern might consist of table names, field definitions, common query patterns and filtering rules such as "always exclude test accounts."

Once that Skill is in use, the same rule may be written down and still get missed. Suppose Claude B produces a query for a regional sales report and doesn't filter out the test accounts. Describe this to Claude A and review its recommendations, which might be to reorganize so that rules stand out, to use "MUST filter" in place of "always filter," or to restructure the workflow section. Update the Skill and test Claude B again on similar requests. The observe-refine-test cycle continues as you encounter new scenarios.